Two kinds of delay show up after adding a JSON schema to a Claude API request. One comes at the start: an unseen schema must be compiled, and the result is then cached for 24 hours, although Claude Opus 5.6 and Claude Sonnet 5.6 may recompile a JSON output schema. The other comes mid-stream, where data lands in bigger chunks and pings may sit 30 seconds apart through a long pause, so idle timeouts need slack. Both delays are part of using structured outputs.